**What SearchFit SEO can do**

SearchFit SEO, a free search engine optimization (SEO) plugin for Claude Code, covers seven tasks according to its marketplace listing. It can audit any website for technical and on-page SEO issues, plan content strategy and generate schema markup in JSON-LD, a structured data format. It can also cluster keywords by intent, detect broken links, optimize internal linking and track AI visibility. The listing says that all of this happens "without leaving your editor."